The vendor negotiation prompt for Claude Cowork, which requests a redline table and a negotiation brief, works for four reasons. It names the columns (clause, current, proposed, our position), so nothing slips through and Legal can scan the table in two minutes. It asks for three asks ranked by value, which shows the negotiator what to trade and what to hold. It requires a walk-away line, the decision point for leaving the table. Finally, the argument is grounded in the user's own spend data rather than the vendor's slide.